**Choosing sweep levels that will not be rejected**

Picture an effort sweep script that loops from the lowest level to the highest on one Claude model: the lower levels return results, and the highest come back as 400 errors. One cause is a request field other than effort. Some configurations of thinking are incompatible with the top effort levels, even on a model that lists those levels. Before building the loop, read the `thinking` setting that the application sends and restrict the sweep to levels which the model permits alongside it.